**The `auto-play-audio-failed` event (Zoom Video SDK for Web)**

`auto-play-audio-failed` fires in the Zoom Video SDK for Web when the browser blocks audio auto-play. The Zoom plugin, a partner-built Claude plugin in Anthropic's knowledge-work-plugins repository, handles it in its event-handling guide with a callback that takes no arguments. That callback shows a button which the user clicks to enable audio.

```javascript
// Auto-play blocked by browser
client.on('auto-play-audio-failed', () => {
  // Show button for user to click to enable audio
  showAudioEnableButton();
});
```